**When a hosted Claude Agent SDK agent stops migrating and starts tuning**

At some point, improving a Claude Agent SDK deployment no longer means changing hosts. Further effort goes into durable session stores for saved conversations, routing across multiple regions, and autoscaling, all on the platform you already have. In the Claude Cookbook's three-tier progression for its Python research agent, which begins with Docker and continues with Modal, you reach that point at the highest tier, Kubernetes.